A beekeeping log app has two modes: a running chat, and one-off questions sent from a widget with no history. In both, the developer wants the hive-records server's tools fixed instead of fetched afresh.

The MCP connector (beta) on the Claude Messages API offers a route for each mode, under the `mcp-client-2026-09-15` or `mcp-client-2026-11-21` beta header. When the API asks a Model Context Protocol server for its tools, the response includes an `mcp_tool_listing` block recording them.

For the running chat, send the assistant message holding that block back unchanged, and keep the beta header the same. The API reuses the recorded list without asking the server again.

For the widget, copy the block's `tools` into the `tools` field of the server's `mcp_toolset`, the entry in the request's `tools` array that configures that server. The API then skips the question to the server and uses exactly those entries.